**Preparing `/mnt/memory` on a self-hosted worker host**

`/mnt/memory` is the parent directory in which the Claude Managed Agents SDK worker (`EnvironmentWorker` in Python, TypeScript or Go) places memory stores for self-hosted sessions. Create it and give your user ownership before starting the worker:

```bash
sudo mkdir -p /mnt/memory && sudo chown "$USER" /mnt/memory
```

The host must be POSIX, meaning Linux or macOS only. A case-sensitive filesystem is recommended.